**A one-line text block for Managed Agents in Java**

Only the text has to be supplied when you create a beta Managed Agents text block with Claude Java SDK v3, which uses API version `2026-10-21`. The block's fixed `type` is a `JsonValue` set by the builder, and the enum member `BetaManagedAgentsTextBlock.Type.TEXT` is gone, so a `.type(...)` call that passed it must be removed. Classes reduced to a single required field gain a factory method for it, here `of`:

```java
BetaManagedAgentsTextBlock block = BetaManagedAgentsTextBlock.of("Hello Claude!");
```

The builder with just `.text("Hello Claude!")` and `.build()` works as well.